**Every run of my deployment fails with `session_creation_rejected_error`, and it's still active. I thought creation errors paused it. I have async tools switched on, if that's relevant.**

It is relevant. On a scheduled deployment in Claude Managed Agents (beta, header `managed-agents-2026-04-01`), the setting `async_tools: {type: "enabled"}` gives each run's session async tools, which change how a client answers tool calls. A run that can't have them fails with `session_creation_rejected_error`, and in this case the deployment does not pause. That differs from errors like `environment_archived_error`, which do pause it.

Because the schedule stays active, the failure can repeat at later firings. If runs keep failing this way, update the deployment with this setting:

```json
{"async_tools": {"type": "disabled"}}
```